S&P - Deterministic Retrieval, the Claude marketplace plugin for structured access to S&P Global data, lists 22 tools. Every tool name begins with `get_`, and most of them, 17 in all, end in `_from_identifiers`, as in `get_prices_from_identifiers`. The first two tools in the list, `get_latest` and `get_n_quarters_ago`, are among the names without that ending.